**Q: Claude is halfway through a long answer and I need my terminal back. Can I hand the conversation off without cutting it short?**

Yes. In Claude Code, run `/background` or its alias `/bg`. The current conversation moves into a background session, which keeps running without a terminal attached, and a response in progress continues there. You can also pass one more instruction with the command:

```text
/bg run the test suite and fix any failures
```

Check on it later in agent view, the research-preview screen opened with `claude agents`. There is one exception: while a `/ship` or `/steward` watch is on, `/bg` leaves the session in the foreground and prints the reason.